Intake, routing, approvals, and status updates can all be automated in the work management platform Asana without writing code. Asana's listing on the Claude Marketplace groups these under the heading "AI automations" and says that they are built "with no code required." The place in Asana where users build them is called AI Studio.